An administrator is preparing a Google Cloud project for a mobile app team that will use Claude Code with its default settings. Looking at the Claude cards in Model Garden, the console area where each model is enabled, she plans to enable a single model and move on.

The defaults call for two. On Google Cloud's Agent Platform (formerly Vertex AI), which is the Google managed Claude service, Claude Code with no model pinned uses `claude-opus-5-5` as its primary model. It uses its default Claude Sonnet model for background tasks. She should open both cards and click Enable on each, taking the IDs from Claude Code's list of default models.

Cost matters here too. Claude Opus models have a higher per-token price than Sonnet models, and anyone who doesn't pin a primary model is billed at the Opus rate.